Losing a single resource is enough to break the setup: when an automated job removes the Amazon S3 bucket, the key that encrypts it, or the roles that give Anthropic access, your bucket no longer works. Cleanup jobs exist in some test accounts, so confirm with the account's managing team that nothing of the kind touches these resources. Having no such automation is a prerequisite for customer-owned storage, the Enterprise Frontier Safeguards beta feature for Sealed Safety Data.